Mei is writing a thin HTTP wrapper for her university lab's tooling and is filling in the function that removes finished bulk jobs sent to Claude. She needs to decide which extra header arguments the function should accept and whether callers must supply them.

The Claude API's Delete a Message Batch endpoint, `DELETE /v1/messages/batches/{message_batch_id}`, lists two headers: `anthropic-version` and `anthropic-workspace-id`. Both take string values and both are optional, so her wrapper can expose them as optional string arguments.

A request that sets the version header alongside the API key looks like this:

```bash
curl https://api.anthropic.com/v1/messages/batches/$MESSAGE_BATCH_ID \
    -X DELETE \
    -H 'anthropic-version: 2026-10-21' \
    -H "Authorization: Bearer $ANTHROPIC_API_KEY"
```

Whichever headers are sent, the batch must have finished processing before it can be deleted, and an in-progress batch must be canceled first.